A backend engineer opens an issue asking why a notebook sets a caching option on its request. The person answering wants to be helpful and keep further discussion out of the issue tracker. Anthropic's claude-cookbooks repository on GitHub has a `review-issue` command (`.claude/commands/review-issue.md`) in which Claude drafts issue replies, and its example Question Response is built around a sample question about the `cache_control` parameter:

```
Hi @username!

The `cache_control` parameter is needed because... [explanation]

For more details, check out the [prompt caching documentation](https://docs.claude.com/en/docs/build-with-claude/prompt-caching).

If you have follow-up questions, our [Discord](https://anthropic.com/discord) is a great place for discussion!
```

The template has three parts. It gives an explanation, left as the placeholder `[explanation]` to be filled in. It links to the prompt caching documentation for detail. It sends follow-up questions to the Discord at https://anthropic.com/discord.